**Troubleshooting notes: access refused in the Claude API beta**

**Symptom: HTTP 400 with `organization_not_enrolled_in_beta`.**
The endpoint requires a beta, and that beta is not enabled for the organization. The error message names the beta value, which shows exactly which beta is missing. The details object is `BetaOrganizationNotEnrolledInBetaErrorDetails`:

```json
{ "error_code": "organization_not_enrolled_in_beta" }
```

**Symptom: HTTP 403 with `remote_sessions_not_enabled`.**
The organization does not have remote sessions enabled. Its details object is `BetaRemoteSessionsNotEnabledErrorDetails`. This error resembles the one above, because both say that something is not enabled for the organization, yet the statuses differ: a beta that is not enabled gives 400, and remote sessions that are not enabled give 403.

**Symptom: HTTP 403 with `ip_not_in_allowed_range`.**
This refusal depends on where the request came from. The organization enforces an IP allowlist, and one of two things is true of the request: its address lies outside the allowlist, or its address is unknown. The details object is `BetaIPNotInAllowedRangeErrorDetails`.

**Telling them apart.**
Both `remote_sessions_not_enabled` and `ip_not_in_allowed_range` use HTTP 403, so a client that branches on status alone would treat a feature that is not enabled and an address that is not allowed as the same failure. The `error_code` distinguishes them, and each of the three details objects repeats that code as its only field.